**Q: My backend method threw an exception. What does the model actually see in an agent built with `/scaffold-commerce-agent`?**

A: It sees the executor's `unavailable_text`, unless the exception has been mapped. In agents scaffolded by `/scaffold-commerce-agent`, a command of the commerce-builder Claude Code plugin (repo anthropics/commerce-agents), the backend is the class that connects the agent to your systems, and the executor runs tool calls against it. The mapping hook is `domain_error` on `BaseToolExecutor`, in `commerce-common/commerce_common/execution.py`. When `domain_error` maps the exception, the model gets that mapped result; any other raise falls back to `unavailable_text`. The scaffold also leaves a TODO on each stub, meaning each backend method still to be wired to a real system.